To make everyone in a Claude Enterprise organization sign in again after a set period, start in the Security section. The person doing this must be logged in as a Primary Owner, an Owner, or a member whose custom role has the Identity & Access permission at "Can manage." The procedure uses "Enable" twice, once to begin and once to confirm, with a duration picked from the dropdown in between. The first click goes on the control beside Shortened session length.